**Q: I was browsing the anthropics/knowledge-work-plugins repository and found a file called voice-constant-tone-flexes.md. What is it for?**

It is a reference file in the brand-voice-enforcement skill of Brand Voice, a Tribe AI plugin for Claude Cowork. Its path is `partner-built/brand-voice/skills/brand-voice-enforcement/references/voice-constant-tone-flexes.md`. The file sets out the skill's core mental model for enforcing a brand's voice in written content, and its name states that model: voice is constant, and tone flexes by context. Voice means who the brand is, which stays fixed across everything it writes. Tone means how the brand speaks in a given moment, which adapts to the situation.